**I'm a bench scientist and can't write database queries. Can I still pull answers out of data in Benchling?**

Benchling built SQL Assistant for that situation. Powered by Claude, it lets scientists generate database queries and dashboards by describing what they want in plain English. It is especially useful for teams with limited technical expertise. As for speed, Anthropic's case study on Benchling, the biotech R&D platform, reported that SQL Assistant cuts the time needed to answer scientific questions from hours to seconds.